Marco teaches an evening programming class and prepares exercises with Claude Code. This week the explanations it writes are thinner than he is used to, and nothing on screen reports a problem. He has been compensating with longer and longer prompts.

Before rewriting more prompts, he should find out which model is answering. Running `/model` inside Claude Code confirms the active model. Two things may have put him on a smaller model than he intended: a choice he made earlier with `/model`, or an `ANTHROPIC_MODEL` environment variable.

```text
/model
```

If the model shown is not the one Marco expects, those two places are where to look. If it is the right one, the usual cause of weaker answers is conversation state, so he can go on to check the reasoning level with `/effort` and the context window with `/context`.